**Glossary: capacity and billing terms for Claude Platform on AWS**

Claude Platform on AWS is the Claude platform operated by Anthropic, with access control and billing supplied by AWS. These terms describe how much an organization can use and how it pays.

**Claude Consumption Unit (CCU).** The unit in which usage is denominated. Metering happens hourly, and AWS Marketplace invoices the total monthly in arrears on your AWS bill. You don't buy CCUs ahead of time: they aren't prepaid credits, and there is neither a balance nor a commitment.

**Rate limits.** Limits that Anthropic administers itself. AWS quota systems play no part in them.

**Usage tier.** A fixed step that bundles rate limits with a monthly spend cap, so a move upward increases the two together. Every new organization is placed on Start. Promotion can happen automatically as paid AWS Marketplace invoices accumulate.

**Monthly spend cap.** The spend ceiling attached to each of the Start, Build, and Scale tiers, counted per calendar month. At the cap, API requests fail with HTTP 429, and resending them is futile until 00:00 UTC on the first of the following month or until the organization is on a higher tier. Requesting a higher tier is the way to raise the cap or get access back early.

**Ramp limits.** A further constraint that restricts how fast an organization's token usage on a model may increase.

**Custom tier.** The badge text on the Claude Console **Rate limits** page. All Claude Platform on AWS organizations see it regardless of their usage tier, so it can't tell you which one you are on.